**Example guides in the Zoom plugin's video-sdk/windows skill**

The `video-sdk/windows` skill in the partner-built Zoom plugin (anthropics/knowledge-work-plugins) includes ten example guides for the Zoom Video SDK for Windows. They cover JWT auth plus session join, video rendering with the Canvas API, and screen share subscription, which the skill flags as different from video. Raw media guides handle YUV420 video capture, PCM audio capture, sending raw video as a virtual camera, and sending raw audio as a virtual mic. The rest address cloud recording control, command channel messaging, and live transcription or captions.